**So every tool in the Sumble plugin is about organizations, lists, jobs or people, and there are around a dozen?**

The count is higher and the range is a little wider. Sumble's Claude marketplace page lists 23 tools. Eighteen of them cover organizations and technologies, organization lists, contact lists, jobs and people. The other five are `GetAccountInformation`, `GetMyCompanyProfile`, `LogOut`, `Query` and `ListTables`. On the page, `GetAccountInformation`, `GetMyCompanyProfile` and `LogOut` are the first three tools named, and `Query` and `ListTables` are the last two. Sumble itself is a plugin for researching companies directly from Claude.